Extending the hill-climbing eval report's prebuilt viewer takes an edit and a rebuild, and both depend on frontend sources that do not get extracted along with the claude-api skill. The need arises when a Claude app's flow has an artifact requirement the viewer does not cover. The rebuild is done by the script `frontend/scripts/build.sh`. The edit that comes before it is made in `report/frontend/atoms.jsx`, to `ArtifactView`.